At month end, a bookkeeper for a family restaurant has transactions to record in freee, repetitive data to enter, and an owner who wants to know how the business is doing. She would like to say what needs doing in plain words.

According to its listing in the Claude marketplace, the freee plugin for Claude addresses all three jobs. Users can draft journal entries, automate data registration (the entering of data into freee), and get instant analysis of their business data. The method, in the listing's words, is "simply describing what you need", which it presents as turning everyday back-office tasks into conversations.

In practice she would add the plugin with "Add to Claude" at claude.com/marketplace/plugins/freee-connector and then describe the entry or the analysis she wants. These abilities are the listing's claims: Anthropic states that it cannot verify that a plugin's tools will work as intended.